**Q: A colleague told me the Infor Industry AI for Claude plugin comes in four parts, one for each of three job roles plus a general one. Is that accurate?**

That is accurate. The Claude marketplace listing for Infor Industry AI for Claude shows four included components: `m3-buyer`, `m3-customer-service-rep`, `m3-foundation` and `m3-production-planner`. Three of them match roles in Infor M3: `m3-buyer` serves the operational buyer, `m3-customer-service-rep` serves the customer service rep, and `m3-production-planner` serves the production planner. The general one is `m3-foundation`, which answers single M3 questions and actions for any role and gets new users started. The plugin requires the M3 connector (M3 BE MCP).